Claude Code Action lets Claude take on three kinds of work in a GitHub repository. As an interactive code assistant, Claude answers questions about code, architecture and programming. For code review, it analyzes pull request changes and suggests improvements. For implementation, it can write simple fixes, refactoring and even new features. The action works through GitHub comments and PR reviews.